**A settings update collides with another edit**

A job is writing a Slack channel's `model` when a second change lands before the job's request finishes. The first request may then fail, and in most such cases none of its settings were stored, although that outcome isn't certain every time. The Claude Tag API (beta, for Claude Enterprise organizations only) reports this situation as a `409` conflict error.